An access-review tool at a university press loops over all plugins and asks who can use each one. For some plugins that plainly exist, the call comes back `404`. Those plugins belong to individual members. In the Plugins API for Claude Enterprise organizations, the installation-settings endpoints under `/v1/organizations/plugins/{plugin_id}/installation_settings` control who can use a plugin, and they apply to organization-owned plugins only. A member-owned plugin gets `404` from them because it has shares instead: records of who the owner has shared it with.

The tool therefore needs two branches. For an organization-owned plugin, it calls `GET /v1/organizations/plugins/{plugin_id}/installation_settings`. For a member-owned plugin, it calls `GET /v1/organizations/plugins/{plugin_id}/shares`. Shares are read-only in this API, so the tool can report them but cannot change them.